When a workspace managed as `anthropic_workspace` needs to come under `anthropic_beta_workspace` in the Anthropic Terraform provider, the procedure depends on the Terraform version. Before Terraform 1.7, two commands do the work, the first run on the old address and the second on the new address:

```
terraform state rm
terraform import
```

Otherwise the move is declared in configuration: the new address gets an `import` block, and the old address gets a `removed` block with `lifecycle { destroy = false }`.